**When a Claude chat user can decline a link but not continue**

If the person in a Claude chat conversation can decline a server's link but can't continue, Claude has refused that link. Links to claude.ai, claude.com, and certain other Anthropic sites are refused in chat. The address itself should be `https` with an ASCII host name, free of labels beginning with `xn--` and free of any embedded user name or password. Claude displays the URL in chat before it's opened. These rules govern link elicitation, the browser-based request for input that a remote Model Context Protocol (MCP) server sends on specification version 2026-07-28.